**Full path is eating my Claude Code status line. How do I show just the folder?**

Take the last path component of `workspace.current_dir`, the current directory field in the JSON that Claude Code sends to the script on stdin. The multi-line status line example does this in all three of its languages. Bash uses the parameter expansion `${DIR##*/}`, which strips everything through the final slash:

```bash
DIR=$(echo "$input" | jq -r '.workspace.current_dir')
echo "📁 ${DIR##*/}"
```

Python calls `os.path.basename`:

```python
directory = os.path.basename(data['workspace']['current_dir'])
```

Node.js calls `path.basename`:

```javascript
const dir = path.basename(data.workspace.current_dir);
```

In these snippets, `input` is the raw stdin text and `data` is the parsed JSON.